A smart-home controller written in Ruby lets Claude adjust lights through a tool, a function passed in the `tools:` parameter. The developer streams the response, concatenates the fragments of the tool's arguments into a buffer and parses the JSON by hand at the end.

That buffer is unnecessary with the Claude API Ruby SDK. When streaming with `tools:` through `client.messages.stream`, the accumulated message, which is the complete message returned by `stream.accumulated_message` once the stream ends, holds the tool input already parsed. It sits in the content blocks whose type is `:tool_use`:

```ruby
stream.accumulated_message.content.each do |block|
  puts block.input if block.type == :tool_use
end
```

The comparison uses the Ruby symbol `:tool_use`, and `block.input` gives the parsed arguments for the lighting function. Fragments from `Anthropic::Streaming::InputJsonEvent` remain available through `stream.each` and `partial_json` if the controller also wants to display the input while it arrives.